Lena, the Claude marketplace plugin by Extuitive for paid social on Meta, breaks a video down into named attributes. For any video, its listing says, a user can get the spoken and on-screen hook, the transcript, overlay text, CTA (call to action), offer, message angle, awareness stage, proof types and pacing. Those attributes can be connected to performance to see which hooks, formats and angles win.